**Q: I'm new to Claude Code and have a folder of Jupyter notebooks. When it edits one, does it rewrite the whole file?**

No. Claude Code has a built-in tool for this called NotebookEdit, and it modifies a Jupyter notebook one cell at a time. Each call identifies the cell it is aimed at by that cell's `cell_id`, so an edit is directed at a specific cell.

There is one case where an edit can be turned down: NotebookEdit refuses to change some files that aren't encoded as UTF-8. A notebook saved in the Windows-1252 encoding is an example. If Claude Code declines to modify an older notebook while the others work, the file's encoding is a likely thing to check.